**Odd one: a run in my `claude plugin eval` JSON scored 0, yet `error` is `null`. I use mocks for my MCP server. Where else should I look?**

Look for `cases[].arms.with[].aborted` on that run. Mocks answer MCP tool calls during a Claude Code plugin eval, and a mock can stop a run through `expect:`, through `abort_when`, or through the agent-mock call budget. When that happens, the `aborted` field appears with three parts: `server`, `tool` and `reason`.

An aborted run scores 0, and its `error` remains `null`. A script that checks only `error` will therefore miss these runs, so test for the presence of `aborted` as well.